# Decision guide: interpreting Auto mode outcomes in Cowork monitoring

Cowork labels Auto mode **Automatically approve**. In that mode a classifier can decide whether a tool call runs, and the `tool_decision` event in Cowork's OpenTelemetry export (Team and Enterprise plans) records the result. The three attributes below are sent by Claude Desktop 3.1623.0 and later.

**Which mode was active?** `permission_mode` gives the permission mode in effect when the call's permission check began. Examples are `"default"` for **Manually approve**, `"auto"` for **Automatically approve**, and `"bypassPermissions"` for **Skip all approvals**.

**Was the classifier involved?** Look for `classifier_verdict`. It is present when the classifier decides the call, and also when Cowork denies the call because the classifier produced no verdict. Such events always show `source` as `"config"`. A `permission_mode` of `"auto"` doesn't guarantee the attribute, because some Auto mode calls have none.

**What does the verdict mean?**

| Value | Meaning |
| - | - |
| `"allow"` | The classifier approves the call. |
| `"block"` | The classifier blocks the call. A check that fails partway through can also end here. |
| `"no_verdict"` | The check runs but yields no usable verdict, so Cowork denies the call. |
| `"unavailable"` | The check can't run or can't finish, for example because the request to the classifier fails, so Cowork denies the call. |

Counting all denials together hides the difference between a classifier objection and a check that never delivered an answer. Chart `"no_verdict"` and `"unavailable"` apart from `"block"`, and remember that a `"block"` count can include interrupted checks.

**Why was it blocked?** `classifier_category` holds the built-in rule that the classifier names when it blocks a call, such as `"data_exfiltration"`. Cowork sends it when the organization's content capture setting includes `toolDetails`.